Spotting a security control that has dropped out of an organization's Security posture results requires saved history, because the response does not name the controls it skips. A control present in an older response and absent from the newest one shows up when the two sets of `id` values are compared. Controls that no response has ever included cannot be found this way. Absence is never grounds for treating a control as Passed when tallying the output of the Compliance API endpoint `GET /v1/compliance/organizations/{organization_id}/security_posture`.